Producers at a podcast network attach long transcript files to Claude, and on heavy upload days all screening stops. The developer spots entries such as `HTTP 413` · `1.3 MB` in the error list.

In Inference hooks for Claude Enterprise, an AI security server gives allow or deny verdicts, and an HTTP `413` from it is a failure. With file checks (beta) in use and **Send file content** on, a server that refuses large request bodies fails on big uploads. Repeated often enough, that can trip the circuit breaker, which stops Anthropic from contacting the server. Prompts as well as files then fail or go uninspected, depending on the **Failure handling** setting.

The preferred fix is making the server accept the full request size. If it can't, the developer lowers **Largest file size (MB)** so that file frames stay under what the server accepts.